**Sandbox settings in Claude Managed Agents: part of the agent or not?**

*Experienced with other agent frameworks, where the runtime is usually baked into the agent definition. I looked for sandbox options next to the model and prompt in Managed Agents and came up empty.*

They live in a different object. Claude Managed Agents defines the sandbox through the environment config, while the agent config carries only what makes up the agent itself: tools, skills, model and system prompt.

Because the environment config stands on its own, it is reusable across agents. A research agent and a reporting agent that need the same kind of sandbox can both use one environment config, with no need to describe the sandbox twice.